**Forgot to pass `vault_ids` when I started a Claude Managed Agents session. I figured `sessions.update()` would patch it in, same as tools. Will it?**

It won't. In Managed Agents (beta), `vault_ids` attaches only at session creation. `sessions.update()` can change `tools` and `mcp_servers` on a single running session without touching the agent object, but `vault_ids` is not something it can add afterward.

To get a session with the vaults attached, call `sessions.create()` again, referencing the same agent, and include `vault_ids` in that call. There is no need to create another agent. For future runs, work out which vaults a session needs before starting it, even when you expect to adjust its tools or MCP servers later.